Engineers at a warehouse robotics simulation company tag pull requests by hand when Claude Code helped, and half of them forget. Their manager wants counts that don't depend on labels.

The Claude Code Analytics API reports two such counts in each record's `core_metrics` object. `commits_by_claude_code` is the number of git commits created through Claude Code's commit functionality, and `pull_requests_by_claude_code` is the number of pull requests created through its PR functionality:

```json
"commits_by_claude_code": 12,
"pull_requests_by_claude_code": 2
```

This record shows 12 commits and 2 pull requests made through those features. The counts measure what went through Claude Code's own commit and PR functionality, so the dashboard should be titled accordingly. One actor can have several records per day, and those must be summed. The endpoint is `/v1/organizations/usage_report/claude_code`, called with Admin API credentials.